On 2026-10-16, the Tasks scope that a Model Context Protocol (MCP) community group had held was transferred to the Tasks and Events WG (Working Group), and the group became an Interest Group. It had been chartered earlier, on 2026-08-04, under the name Agents WG. The group that came out of that conversion is the MCP Agents Interest Group.